**Reviewing rules without the pane**

People who run the code-modernization plugin for Claude Code without its live pane can still review business rules, answering the review deck's questions in pop-ups, with results going to the same `RULE_REVIEWS.json` and `RULE_REVIEWS.md`. The two routes can be mixed: the deck rereads the file before each write so nothing recorded meanwhile disappears, and a `note` holding the reviewer's own words appears on the card and survives a new verdict. The pop-up route is the command `/code-modernization:modernize-review <system> [flagged|p0|all]`.